"As easy as having a conversation" is how one Claude marketplace listing characterizes the work of starting, running and growing an online store. The comparison comes from the listing for the Shopify plugin, which opens its description by saying that Shopify for Claude brings all three of those activities to that level of ease.